The `cold-start-interview` skill in Anthropic's `ai-governance-legal` plugin sets a strict rule for probing integrations. Claude is told to report ✓ only if an MCP tool call actually succeeded. A connector that is configured but untested is to be marked ⚪, with a one-line how-to for confirming it. The skill forbids reporting ✓ based on `.mcp.json` declarations alone, since that "misleads users into thinking something is wired up when it isn't."